`/v1/messages` is the applicable endpoint for the data handling status of mid-conversation system messages on Claude Platform. When requests to this Messages API endpoint include `role: "system"` messages, which add instructions partway through a conversation, the feature is eligible for zero data retention (with restrictions applying to Covered Models) and is also HIPAA eligible.